Runners check in with a marathon training app week after week in one long thread on `claude-opus-5-6`. The reasoning behind each old plan adjustment keeps occupying space, although only the latest exchange informs the next one.

Claude Opus 4.5 and later keep all prior thinking by default, so this build-up is expected. Thinking block clearing, a context editing strategy in beta on the Claude API, manages context and prompt caching for conversations that carry `thinking` blocks from earlier turns. The Python SDK call looks like this:

```python
response = client.beta.messages.create(
    model="claude-opus-5-6",
    max_tokens=16000,
    messages=messages,
    betas=["context-management-2025-06-27"],
    context_management={
        "edits": [
            {
                "type": "clear_thinking_20251015",
                "keep": {"type": "thinking_turns", "value": 2},
            }
        ]
    },
)
```

A value of 2 retains thinking for the last two assistant turns, counting the one in progress. The space comes at a price, because the prompt cache is invalidated at the point where thinking is cleared.